Each test item in the human-graded example of the Claude Cookbook's "Building evals" recipe (March 3, 2024) is a Python dictionary with two keys: `question` for what Claude is asked and `golden_answer` for the grader's reference. To send an item to Claude, the question goes inside `<question></question>` tags after the line "Please answer the following question:", forming one user message. The function that assembles this message is `build_input_prompt`.

```python
eval = [
    {
        "question": "Who won the super bowl in 2024 and who did they beat?",
        "golden_answer": "A correct answer states that the Kansas City Chiefs defeated the San Francisco 49ers.",
    },
]

def build_input_prompt(question):
    user_content = f"""Please answer the following question:
<question>{question}</question>"""
    messages = [{"role": "user", "content": user_content}]
    return messages
```